**Timeline: Andy Fang's return to coding at DoorDash**

Andy Fang, co-founder and CTO of DoorDash, told this history to Claude Code creator Boris Cherny in Anthropic's Office Hours interview. Every stage below is Fang's own account.

**Age nine.** Fang, who grew up in the Bay Area, joined a summer coding camp that his mother had chosen for his brother. He was the one who picked it up.

**2013.** He wrote all the DoorDash code himself in a Stanford dorm room.

**The scaling years.** As DoorDash grew, he stopped coding. He did not ship production code again until he used Claude Code, a return that he called "a major comeback."

**First try with Claude Code.** Fang set out to build actual production features and to ask nobody for help. He did not reach production unaided, because he could not get the agent to understand how to configure his local environment correctly.

**Probably the beginning of 2026.** He repeated the experiment, and in his words "it just worked." He later reached a point where he was shipping to production in five different languages. Fang linked this to an inflection point with the latest models in being able to figure things out, and he said that the change is very hard to believe until a person forces themselves to play with the tools.

**At the time of the interview.** Fang usually ran Claude Code in the terminal and sometimes experimented with the desktop app. His personal goal was to avoid writing code manually and to have Claude Code write basically everything.